A lab manager is writing a one-page guide for new research assistants and wants to list exactly which actions a scholarly search plugin gives Claude, with the names spelled correctly.

For SciSpace, the list is short. The plugin's page in the Claude marketplace shows two tools, meaning named actions that the plugin provides:

```
search-papers
add-column
```

The names `search-papers` and `add-column` match the two activities that the listing describes. One is searching research papers by topic or research question, with results shown in an interactive table in Claude. The other is building an evidence table by adding AI-generated columns, such as methods used or limitations, to those results. The manager can note that the listing's example requests are plain sentences, such as "Add columns for methods, population sample and findings."